# Troubleshooting: Claude Desktop still asks the user to click Connect

**Symptom:** An administrator turned on **Auto-connect** (`oauth.autoConnect`) or **Auto-connect with your identity provider** (`oauth.enterpriseManaged`) for a managed MCP server in Claude Desktop 20.10192.0 or later, but a user has no connection.

**First check:** Search `main.log` for `auto-connect: not connected` or `auto-connect: left for Connect`. The reason is recorded under `why`. In the meantime, the user can sign in with a click, as with any other server.

## Causes with either switch

- **The account doesn't match.** The sign-in is kept only when the account carries the user name or email address of the person signed in to Claude Desktop. **Auto-connect** skips the comparison where Claude Desktop doesn't know who the user is.
- **The user opted out.** A server that the user disconnected or switched off gets no automatic sign-in.

## Causes with Auto-connect only

- **The device isn't Windows.** The switch is for identity providers that sign a user in with no prompt on Windows. Users on macOS and Linux still click.
- **Claude Desktop is waiting.** It tries when the app starts and when an access token expires with no refresh token. After a failure, it holds off for up to four hours. The identity provider may log a declined try as a failed sign-in.
- **The user is unknown and the Windows account is shared.** Claude Desktop doesn't know the user when users sign in neither with a Claude account nor to a bootstrap server, and the model provider is reached with an API key, a credential helper, AWS sign-in, an AWS profile, gcloud sign-in, or a Google credentials file. It then takes the Windows account without comparing names. If several people have used Claude Desktop under that Windows account, it makes no attempt at all.